Three fields on `response.usage` in the Claude API Python SDK report what prompt caching did for a request. `cache_creation_input_tokens` counts tokens written to the cache, billed at about 1.25x cost. `cache_read_input_tokens` counts tokens served from the cache, at a reduced price that differs by model. `input_tokens` counts uncached tokens, billed at full cost.

```python
print(response.usage.cache_creation_input_tokens)  # written to cache
print(response.usage.cache_read_input_tokens)      # served from cache
print(response.usage.input_tokens)                 # uncached
```